Each month, the maker of a contract-review plugin totals Claude costs per client and re-invoices them by hand. She would prefer that the charges land directly on each client's own Claude organization.

Linked billing (Claude Platform OAuth, beta) does this on the Claude API once the client has approved her app. A request sent as her operator service account needs three things: the user profile holding the client's connection, a `billing_policy` in the body, and the `user-profiles-billing-2026-10-01` beta header. In the Python SDK:

```python
import anthropic

client = anthropic.Anthropic()

message = client.beta.messages.create(
    model="claude-opus-5-6",
    max_tokens=1024,
    messages=[{"role": "user", "content": "Hello, Claude"}],
    betas=["user-profiles-billing-2026-10-01"],
    user_profile_id="uprof_01HV9Z",
    billing_policy={"type": "billing_policy", "bill_to": "user_profile"},
)
```

The SDK turns `user_profile_id` into the `anthropic-user-profile-id` header, and `bill_to: "user_profile"` makes the client's organization pay.